**Q: So for science, the differentiation skill in anthropics/k12-teacher-skills has to cite both a lower-grade standard and a later one, word for word? Just checking that I have it right.**

That's right. The `k12-lesson-differentiation` skill requires Claude to identify two things from the lesson materials or Learning Commons Knowledge Graph data. The first is the prior-grade Performance Expectation (PE) or disciplinary core idea (DCI) element that the below-level scaffold should route students up from. The second is the forward PE that the above-level extension should preview. Both have to be named verbatim, and the skill counts leaving out either one as a critical failure.